A developer who wants the smallest working program on Claude Managed Agents goes through four steps in sequence. The code begins with an agent, moves to an environment, then to a session, and finishes at the stream. Three of those steps match core building blocks of the product. The remaining building block is the vault, which completes the set of four behind the high-level architecture: vaults, environments, sessions and agents.